Anthropic's Enterprise AI Transformation Guide for Life Sciences recommends four safeguards for AI that touches patient data in clinical research: appropriate agreements with vendors who access protected data, encryption in transit and at rest, role-based access, and breach-notification procedures. It adds that patient data minimization and purpose limitation should be treated "as design principles, not afterthoughts."